Sensitivity label blocking (Enterprise plans) adds limits on older and encrypted files in Claude for Excel, PowerPoint, and Word while the organization blocks at least one Microsoft Purview label. Office 97-2003 files and encrypted files cannot be attached. Encrypted documents in Word and Excel for the web are blocked, because Office for the web does not let Claude read the label. Open those documents in the desktop app.